**Saying what an MCP tool does and when to call it**

Two questions need precise answers for each tool in an MCP connector headed to Anthropic's directory: what does the tool do, and when should it be invoked? The answers have to agree with what really happens when the tool runs. They should also stay about the tool, without turning into directions for Claude's conduct. The place where an author gives these answers is the tool description, which the directory's criteria ask to be narrow and accurate.